`mcp_tool` hooks in Claude Code retry, as of version 2.1.354, when their server restarts or its connection keeps dropping. Before that change they blocked. Because of the retry, a hook may run twice. To block when the retry fails, set:

```
"onFailure": "block"
```

Managed `PostToolUse` hooks also changed in 2.1.354. A failed tool call stays an error when such a hook rewrites its output, so the hook can't turn the failure into a success.